**`descriptive`, `not_applicable` and `not_evaluated`**

Three `status` values in the Claude Compliance API security posture response share the `rating` `descriptive`. The status `descriptive` marks an information-only control, which is reported and not rated; any attestation on it is never shown. The status `not_applicable` means that the control does not apply to the organization. The status `not_evaluated` means that a setting could not be read: either the control's own setting or another one that decides whether the control applies. The last two can appear on any kind of control.